**`@Claude !restart` after connecting a Claude Tag gateway**

`@Claude !restart`, sent in a Slack thread, makes Claude continue from a fresh session with your organization's current configuration. It is the fallback when Claude can't see a newly connected Claude Tag gateway, a service you run between Claude and internal systems. New threads don't need it, because they pick up the connection on their own. In a thread that was already running, first ask Claude to use the gateway and give its address, and send the command only if Claude still can't see it.

```text
@Claude !restart
```